The Claude Mythos models are missing from the compaction lineup on Claude Platform on AWS. Automatic summarization of long conversations is available there with Claude Haiku 5.5, Claude Sonnet 4.6, 5, 5.5 and 5.6, Claude Opus 4.6, 4.7, 4.8, 5, 5.5 and 5.6, and Claude Fable 5, 5.1 and 5.2, through either Managed Agents or the Messages API; Claude Haiku 4.5 is supported through Managed Agents alone. On both APIs, the feature is the beta known as threshold compaction.